Section 9.4.1 (General Approach) of FDA-Clinical-Protocol-Template.md, in the clinical-trial-protocol skill of anthropics/healthcare, suggests indicating whether covariates are pre-specified in the protocol itself or later in a Statistical Analysis Plan (SAP). It further suggests stating whether the assumptions underlying statistical procedures, such as normality, will be checked, and whether corrective procedures such as transformation or nonparametric tests will be applied.